**I assumed agent connectivity was only a headache for enterprises buying AI. Do software vendors really struggle with it too?**

They do, according to Anthropic's case study on Workato, which describes parallel problems on both sides. Enterprises face a governance challenge: they need policy-driven access controls, audit trails and a way to manage hundreds of agent connections across business units while keeping to security and compliance standards. SaaS platforms have a different burden. Building the infrastructure that connects agents to their product pulls engineers away from core product work, and supporting several AI providers demands constant adaptation. Workato addresses the vendor side as well, powering SaaS platforms so they can make their products agent-ready for thousands of customers.